Suppose you upgraded the Anthropic Python SDK to its latest version and the new features you expected still don't appear. Before assuming that the release lacks them, check what your program actually loads:

```python
import anthropic

print(anthropic.__version__)
```

The likely explanation for this symptom is that your Python environment is still using an older version of the `anthropic` package.